At a regional bank on Claude Enterprise, an analyst groups daily Claude usage by several dimensions and notices that busy days always stop at exactly 100 entries. His workaround is to run many narrower queries and stitch the pieces together.

The ceiling comes from the legacy Claude Enterprise `usage_report` and `cost_report` endpoints, where a time bucket holds no more than its top 100 groups. The Usage and Cost Analytics API, currently in beta, has no such per-bucket cut: `GET /v1/organizations/analytics/usage` and `GET /v1/organizations/analytics/cost` return a row for every combination that has data. He sets `time_bucket_width=1d`, keeps his `group_by[]` list and sends `anthropic-beta: analytics-usage-cost-2026-08-24`. `limit` is then the number of rows per page (up to 1,000), so he pages through to collect them all; the SDK fetches the remaining pages as results are read.